Access Transparency, which is the Compliance API's record of Anthropic personnel accessing your data, turns on for good in a workspace after any of these actions in the organization carrying Enterprise Frontier Safeguards (EFS) customers' traffic:

* Turning on EFS
* Turning off Anthropic Human Review
* Attaching a bucket
* Attaching a customer-managed key

Only registering a bucket has no such effect. While Human Review is on, Anthropic can refuse either attachment. The rules apply on Claude Platform, Claude Platform on AWS, and Claude Models on Google Cloud (Anthropic managed).